Few or no tokens read from the prompt cache on a follow-up Claude Messages API turn leaves two suspects: either the application altered its request, or the request was unchanged and no cache entry existed for it to read. Cache diagnostics separates them, provided the turn carried a real `previous_message_id`. The altered request surfaces as a `cache_miss_reason` with a type such as `tools_changed` or `messages_changed`, which names what to repair. The missing entry surfaces as `diagnostics: null` next to the low `usage.cache_read_input_tokens`.